**Our database holds Agent Skill versions as long numbers like `"1759178010641129"`. What should we store once we leave the Skills API beta?**

Those are epoch-microsecond version strings from the `skills-2025-10-02` beta. After migrating, save the version's `id` in their place, or use `latest` if you want the newest version. A Skill reference in a Claude API Messages request accepts a version ID, `latest`, or, for Anthropic's pre-built Skills only, the catalog version.

This Python `container` value for a Messages request pins a custom Skill by version ID:

```python
container = {
    "skills": [
        {
            "type": "custom",
            "skill_id": "skill_01AbCdEfGhIjKlMnOpQrStUv",
            "version": "skver_01AbCdEfGhIjKlMnOpQrStUv",
        }
    ]
}
```

For production, pinning an ID is the recommended choice, since `latest` picks up each newly uploaded version immediately.